**Detecting a truncated Artifact download**

A transfer that aborts before its last chunk counts as a failed download, and for a single file lacking a `Content-MD5` checksum header it is the only evidence that something went wrong. Truncation follows from an error partway through, such as a compressed file that turns out too large when decompressed, or from exceeding a time limit, as a big ZIP archive can over a slow connection. The status code doesn't reveal it: the Claude Compliance API's Artifact version download, `GET /v1/compliance/apps/code/artifacts/{artifact_id}/versions/{version_id}`, has already sent `200` by then.